# How scopes govern the local Microsoft 365 connector

The local Microsoft 365 connector in Claude Desktop on 3P is a server that the app runs on the user's device, where it calls Microsoft Graph after the user signs in to Microsoft Entra. A scope is a permission for that access, and two places control it. One is the Entra app registration dedicated to local mode, where an administrator consents to permissions. The other is the `scope` field of the connector's entry in managed configuration. Three different failures trace back to these two places, and each looks different to the user.

The first failure appears when a tool runs. If it returns a permission error or a Graph `403`, it needs a scope that it doesn't have. Either the app registration lacks consent for that scope, or an explicit `scope` list in the entry leaves it out. The remedy covers both possibilities: add the scope to the registration and to the entry, then grant admin consent.

The second failure concerns write tools. They are missing, or they fail, when the entry's `scope` field doesn't list the matching write scope. An administrator resolves this by adding that write scope to the entry and consenting it on the app registration too.

The third failure happens earlier, during configuration parsing. A scope name that Claude Desktop doesn't recognize causes the app to reject the entry itself, so the connector doesn't show up in settings at all. An edit meant to repair a `403` can therefore remove the connector if the new name is mistyped. Configuration parsing messages are written to `main.log` in the Claude Desktop logs directory.